Between 20 and 30 chart images, or more, are expected in an initiation report built with Anthropic's equity-research plugin, and they must exist as files before the Word document is created. Python produces them through matplotlib or plotly. The actual PNG/JPG images are afterwards placed inside the report's text sections, wherever appropriate, using the DOCX skill. This "20-30+" requirement is addressed to Claude in `assets/report-template.md`, the report template of the initiating-coverage skill in the anthropics/financial-services repository.